# Questions and answers: where a self-hosted Claude Managed Agents server keeps files

**Why is the Files API off on a new server?**
A self-hosted Claude Managed Agents server needs a file store, a place to hold the contents of files. `files.store.backend` (`CMA_FILES__STORE__BACKEND`) names that place and has no default. The Files API stays off until it's set.

**Which values does it take?**
There are four: `azure`, `gcs`, `s3`, and `directory`.

**Can any server use any of them?**
No. `azure`, `gcs`, and `s3` each need `store.backend: postgres`. `directory` is meant for servers on one host.

**What does Azure need?**
Two settings, neither with a default. `files.store.azure.account` (`CMA_FILES__STORE__AZURE__ACCOUNT`) is the storage account, and `files.store.azure.container` (`CMA_FILES__STORE__AZURE__CONTAINER`) is the container in that account.

**And `gcs`?**
One setting with no default: the bucket name in `files.store.gcs.bucket` (`CMA_FILES__STORE__GCS__BUCKET`).

**Does `s3` need a Region as well as a bucket?**
Yes. The bucket name goes in `files.store.s3.bucket` (`CMA_FILES__STORE__S3__BUCKET`), and the bucket's AWS Region in `files.store.s3.region` (`CMA_FILES__STORE__S3__REGION`). When `AWS_REGION` is set, its value is the default Region. When it isn't, `files.store.s3.region` is required.

**Can `directory` point at a folder that isn't there yet?**
`files.store.directory.path` (`CMA_FILES__STORE__DIRECTORY__PATH`) has no default and must be the path of an existing directory, so create the directory first.

**Where do these settings go?**
They go in the server's YAML settings file, which is `compose.config.yaml` under Docker Compose and the Helm chart's `server.config` value on Kubernetes. Credentials never go in that file. The server reads them from environment variables, or from the identity that the cloud attaches to the host.